**Which call should a birdwatching log use?**

Hobbyists dictate sightings into a phone, and a Python backend asks Claude to turn each one into a record with species, count and location. The developer has a schema ready and is unsure whether to call `messages.create()` and check the result afterwards, or whether the SDK offers something shorter.

For structured outputs, the Claude API feature that holds responses to a JSON schema, the recommended call is `client.messages.parse()`. It validates the response against the schema automatically, so that step doesn't have to be written by hand.

Two parameter names come up along the way. `output_format` is a convenience parameter that some SDK methods accept, `.parse()` among them. The canonical API-level parameter is `output_config.format`, and a direct `messages.create()` call uses it as `output_config: {format: {...}}`. In the Python SDK, `messages.parse()` raises an error when the JSON is cut short.